**ZDR arrangements don't enforce BAA limits**

A zero data retention (ZDR) arrangement on the Claude API doesn't act as a filter for features that your Business Associate Agreement (BAA) leaves uncovered. A request using such a feature isn't blocked by the arrangement and can complete normally. The web fetch tool is one of these features: eligible for ZDR, but not covered for protected health information (PHI). Because nothing stops the call, its success proves nothing about coverage. The HIPAA Implementation Guide is where to check what the BAA covers.